Administrators who restrict outbound traffic have two hosts to allow before Claude can open Gmail attachments in Claude Desktop on third-party inference (version 19.56994.0 or later, with a `managedMcpServers` entry for Gmail). Allowing only the MCP server is not enough, because the app reads the attachment from a different host. Devices need outbound HTTPS to the Gmail MCP server at `gmailmcp.googleapis.com` and also to `gmail.googleapis.com` for the attachment itself.